Selecting an environment is the last choice before clicking **Create session** when a Claude Console session is set up to reach a private MCP server through an MCP tunnel (Claude Platform, research preview). The tunnel, **Subdomain** and **Path** have been filled in by then. This choice does not always pass silently: the Console may show a warning stating that the environment blocks MCP servers.